**`additionalProperties` must be false**

The `additionalProperties` key in a JSON schema for structured outputs keeps Claude from adding fields that the schema doesn't list. Setting it to false is not optional, because the Claude API requires this setting in a schema sent through `output_config`. In Python the value is written `False`, with a capital letter:

```python
schema = {
    "type": "object",
    "properties": {"unit": {"type": "string"}},
    "required": ["unit"],
    "additionalProperties": False,
}
```